When a contractor leaves a mobile-payments startup, an offboarding helper lists the Claude API keys in that contractor's project area and prints where each key belongs. After the move to API version `2026-10-21`, the list still shows the right keys, but the "belongs to" line is empty.

Only the response changed. The Admin API's `workspace_id` filter on the API key list endpoint works under the same name as before, which is why the correct keys come back. The `workspace_id` field on each key object is gone from list, retrieve, and update responses.

The helper should read `scope` instead. This is more than a rename, because the values differ: a workspace key, including a default-workspace key, has its real workspace ID at `scope.workspace_id`, and an organization key has `{"type": "organization"}` with no workspace ID.